**One function, two payers: a Python example for Linked billing**

This function uses the Anthropic Python SDK and `claude-opus-5-6` in a product that has a user profile per person and one linked profile per customer organization. Linked billing is in beta on the Claude API, and the client authenticates as your operator service account.

```python
client = anthropic.Anthropic()

def ask(text, customer_pays, customer_profile_id, person_profile_id, opaque_id):
    messages = [{"role": "user", "content": text}]
    if customer_pays:
        return client.beta.messages.create(
            model="claude-opus-5-6",
            max_tokens=1024,
            messages=messages,
            betas=["user-profiles-billing-2026-10-01"],
            user_profile_id=customer_profile_id,
            billing_policy={"type": "billing_policy", "bill_to": "user_profile"},
            metadata={"user_id": opaque_id},
        )
    return client.messages.create(
        model="claude-opus-5-6",
        max_tokens=1024,
        messages=messages,
        user_profile_id=person_profile_id,
    )
```

In the first branch the customer pays, so the request names the organization's profile. The individual is identified separately through `metadata.user_id`. Pass an opaque value as `opaque_id`, never a name, phone number or email address.

In the second branch you pay, and the person's own profile ID remains valid. No `billing_policy` is sent, which makes the beta header optional. This branch is refused with `linked_billing_required` if Anthropic has limited your organization to billing customers.

Two things are missing from the function. The first is logging: both branches return responses that are silent about the payer, so record each `bill_to: "user_profile"` request yourself.

The second is handling refusals in the first branch. One cause is a code exchange for a change of OAuth scopes that failed with a 5xx response. The customer's earlier connection to your profile might have ended, and customer-billed requests stay refused until a new exchange succeeds. Have the customer approve the new scopes again. Should that exchange return `invalid_grant`, unlink the customer and have them link again.